**A slow batch does not extend retention**

*My batch sat in processing for most of a day. I assume the 29 days begin when it ends, so I get the full window for outputs?*

That assumption is off: the count begins when the batch is created. The Message Batches API keeps the requests you submitted and the responses Claude generated for at most 29 days from `created_at`, and the `ended_at` time plays no part.

Batches can take up to 24 hours, so a batch that spends 20 hours processing has already used those hours of its window by the time results are ready. Inputs and outputs share the same limit. Once 29 days have passed, the results can no longer be downloaded, so schedule retrieval against the creation time.